**Q: `state.disabled.reason` on `anthropic_telemetry_destination`: four possible reasons, right? Which ones?**

Right, there are four. In the Anthropic Terraform provider, `anthropic_telemetry_destination` manages an OpenTelemetry destination, and its `state.disabled.reason` attribute has these nested attributes:

- `caller`
- `invalid_address`
- `redirect`
- `sustained_failure`

All four are read-only, and each is a nested attribute with its own path, such as `state.disabled.reason.redirect` or `state.disabled.reason.sustained_failure`. Together they serve the purpose of `reason`, which is to say whether a caller or the API disabled the destination and, when the API did, why. The parent `state` attribute shows whether the destination receives deliveries at all, and Terraform does not change it.